**Data retention page: connecting a customer's EFS bucket**

The Data retention page of the Claude Console is where you connect a customer's own bucket for Enterprise Frontier Safeguards (EFS). Select **Organization** at the top, then follow **Connect storage** under **Storage destinations**. In the dialog box, select **Use this storage destination exclusively for one of your customers** and pick the customer's user profile, which can't be added later. Should the checkbox be absent, cancel the dialog box and register the bucket with the Admin API.